**For alerting, I'd rather group Claude API failures by the error's `type` string than by HTTP status. Do the two line up?**

Mostly. These are the usual pairs:

| Status | Type |
| --- | --- |
| 400 | `invalid_request_error` |
| 401 | `authentication_error` |
| 402 | `billing_error` |
| 403 | `permission_error` |
| 404 | `not_found_error` |
| 409 | `conflict_error` |
| 413 | `request_too_large` |
| 429 | `rate_limit_error` |
| 500 | `api_error` |
| 504 | `timeout_error` |
| 529 | `overloaded_error` |

Two types cross those rows. `invalid_request_error` might also accompany a 4XX status missing from this table, and `timeout_error` arrives with statuses besides 504, such as a 500. Record both values in each alert: the status code and the `type` inside the JSON body's `error` object.